The founder of a two-person translation agency has just hired a freelance developer and wants him to have his own access to the agency's Claude Console organization. She holds the Admin role but has never added anyone before.

The Members page of the Claude Console handles this, and only organization Admins can use it to manage invitations. Her steps are:

1. Log in as an Admin.
2. Go to the Members page at platform.claude.com/settings/members.
3. Click the "+ Invite" button in the upper right corner.
4. Type the developer's email address in the text box.
5. Select his role from the drop-down.
6. Click "Send Invites."

The developer then receives an invite by email. These steps add a person to the overall Console organization; working within a specific Console Workspace has separate instructions.